Switching to a different model does not get a subscriber around the weekly cap on Claude usage, because that limit applies across all models. Alongside it sits a shorter one measured over five hours. These two limits, five-hour and weekly, belong to the Claude Pro plan for individual consumers.